A marketing coordinator at a tea company wants help drafting a spring promotion push and asking how last month's one performed. She needs the draft to wait for a person, and she needs any performance statement to rest on real data.

The `marketing-campaigns` merchant flow is built for this, with the tools `get_campaign_performance`, `get_listing` and `stage_campaign`. When her developer runs `/add-commerce-flow marketing-campaigns`, a command of the commerce-builder plugin for Claude Code in the repository anthropics/commerce-agents, the command tells Claude to pin two behaviors in the starter eval cases. A campaign is staged and never launched. Performance claims follow a campaign read. The cases go into the project's `evals/` directory, use real ids from the company's catalog, and follow the case shape in the plugin's commerce-evals skill.